An administrator who wants Claude to pass files to and from administrator-deployed `http` MCP servers in Claude Desktop on 3P needs version 19.28495.1 or later, a server that supports file exchange, and two settings that start out off. Sending files from a session's folders, plus a user's attachments in a task, is turned on by setting `mcpFileUploadsEnabled` to `true`. Saving files that a server offers for download is turned on the same way with `mcpFileDownloadsEnabled`. For Code sessions in WSL the minimum version rises to 20.24353.0. Code sessions on an SSH host and HIPAA-ready organizations on the Enterprise Admin Console can use neither key.